An organization can limit access to certain IP addresses and limit members to the desktop extensions on its allowlist. In the Compliance API's effective organization settings, the address restriction ("IP allowlist" for admins) is reported by `ip_allowlist_enabled`, with the permitted addresses held in `ip_allowlist_ip_ranges`. The extension restriction ("Desktop extension allowlist" for admins) is reported by `desktop_extension_allowlist_enabled`. Whether SCIM directory sync is turned on shows up as `directory_sync_enabled`.